`estimated_tokens` reports the approximate number of reasoning tokens produced since the previous estimate, not since Claude started thinking. The Claude API includes this beta field in streamed `thinking_delta` events when a request carries the `thinking-token-count-2026-05-13` header. A client keeps its own total and adds each number to it: values of 80, 120 and 40 mean about 240 tokens so far. An event with no estimate has `null` in the field and contributes nothing to the sum.